**Download File and Get File Metadata in the Claude Files API**

Download File and Get File Metadata are two GET operations in the Claude Files API that target one file, identified by `file_id`. Download File returns the file's content, and Get File Metadata retrieves its metadata.

```
GET /v1/files/{file_id}/content   Download File
GET /v1/files/{file_id}           Get File Metadata
```

The paths differ only in the trailing `/content` segment.